**Q: If I set `clear_tool_results_above_tokens` in the commerce-agents shopping agent, my saved conversation history stays intact, right? Only the API's copy loses the old tool results?**

Correct. When `clear_tool_results_above_tokens` is set in the `shopping_agent_runtime` package of anthropics/commerce-agents, each model call also asks the API to clear old tool results from its own copy of a long conversation. This is server-side context editing, and the message list that your host stores is untouched.

Keep it distinct from the compaction in the loop used for a model before 5.5. That loop compacts a long `messages` list itself, and when the `turn_complete` event has a nonzero `results_cleared`, the host has to store the whole list again.